An embedded-systems engineer has a firmware build that takes 25 minutes. In Claude Code she asks for the build to be given more time, but it never gets past ten minutes. She wants a higher cap while quick commands keep their short default.

`BASH_MAX_TIMEOUT_MS` is that cap: the maximum timeout, in milliseconds, that the model can set for a foreground Bash or PowerShell tool command. Its default is 600000, or 10 minutes. This allows up to 30 minutes:

```bash
export BASH_MAX_TIMEOUT_MS="1800000"
claude
```

The effective ceiling is the larger of this value and `BASH_DEFAULT_TIMEOUT_MS`, the default foreground timeout, so a lower maximum never undercuts a higher default. An effective ceiling longer than 2 hours also becomes the maximum time limit for background commands in unattended sessions. That background time limit requires Claude Code v2.1.285 or later.